Diego teaches an internal workshop on infrastructure as code. For a demo he wants to show only a handful of the storage buckets linked to the team's Anthropic organization, while his regular inventory job must keep seeing every one.

One argument covers both cases. In the `anthropic_beta_external_storages` data source of the Anthropic Terraform provider (public beta), `max_items` is a number that sets the maximum number of items to fetch. When it is unset or 0, all items are fetched, so 0 means no limit rather than an empty result.

```hcl
data "anthropic_beta_external_storages" "demo" {
  max_items = 5
}

data "anthropic_beta_external_storages" "inventory" {}
```

The first block fetches at most five External Storage entries. The second leaves `max_items` out and fetches them all, as `max_items = 0` would.